A new teammate on a board-game rules bot notices that its `roll_dice` and `look_up_rule` tools set `strict: true`, which makes Claude's tool inputs follow each tool's schema. Out of curiosity he asks what Claude Platform keeps after such a call: the players' questions, the answers, or the tool definitions?

Strict tool use runs through the same grammar pipeline as structured outputs, the feature that constrains Claude's output to a JSON schema, so one retention statement covers both. Their eligibility for zero data retention (ZDR) is qualified. Prompts are not stored, and neither are Claude's outputs. The JSON schema is the only item cached, and it stays for up to 24 hours since its last use.

The qualification has a second part: restrictions apply to Covered Models. The team should check whether its model is a Covered Model before treating the statement as complete.